**Auto mode and `rm` in Git Bash on Windows**

Auto mode on Windows was improved in Claude Code 2.1.358, released December 24, 2026. The improvement concerned an `rm` command in Git Bash whose target isn't written out, such as:

```
cd out && rm -rf *
```

Auto mode began checking such a command instead of asking about it or refusing it.